**`tool_use` and `tool_result` pairing in an MCP client**

A `tool_use` block is Claude's request, in an Anthropic Messages API response, to run a tool, and a `tool_result` block is the client's answer to it. A Model Context Protocol (MCP) client that loops over these requests has two obligations each turn. It replays the assistant message exactly as Claude returned it, with any thinking blocks left in place, and it answers every `tool_use` block from that message inside one user message. When requests and results fail to line up, the Messages API rejects the conversation.